**`slack_channel_id`**

`slack_channel_id` identifies the Slack channel where usage originated, on rows of the legacy Claude Enterprise report `GET /v1/organizations/analytics/user_cost_report`. It is populated only when `slack_channel_id` is in `group_by[]`. Even then it is null for usage outside Slack, for some Claude Tag (Claude in Slack) usage that has no channel recorded, and for usage recorded before channel attribution was enabled.

```bash
curl -G https://api.anthropic.com/v1/organizations/analytics/user_cost_report \
    -H 'anthropic-version: 2026-10-21' \
    -H "Authorization: Bearer $ANTHROPIC_API_KEY" \
    -d 'starting_at=2026-09-01T00:00:00Z' \
    -d 'group_by[]=slack_channel_id'
```